Tomasz trains new paralegals and is writing a one-page handout. He needs to tell them which kinds of request a legal add-on for Claude comes prepared for, using the exact names they will see.

The AI Lawyer plugin for Claude includes five skills, each describing one kind of task and when to use it:

- `case-organization` sorts work in AI Lawyer into cases.
- `contract-review` examines a contract or other legal document kept in AI Lawyer.
- `document-drafting` drafts, revises and exports an agreement.
- `get-started` helps with setting up and trying AI Lawyer after connecting it.
- `legal-research` researches a legal question and reports the answer with its sources and limits.

Tomasz can copy those five names into the handout, noting that the plugin also includes a connector to mcp.ailawyer.pro.